For the RFC 7523 jwt-bearer grant in the Claude API, a JWT's `iss` claim has to be exactly the same as the URL stored for the trusted external identity provider, so a value that is merely similar does not meet the rule. The stored URL lives on the federation issuer, the organization's record of that OIDC provider, represented in beta by the `BetaFederationIssuer` object. The field that holds it is `issuer_url`.